**Why a long MCP result ends up in a file in Claude Code**

Past 50,000 characters, a successful text result from an MCP (Model Context Protocol) tool gets saved to a file by Claude Code. The rule covers tools that don't declare `anthropic/maxResultSizeChars`, the annotation through which a tool states its own character limit for text content. The environment variable `MAX_MCP_OUTPUT_TOKENS`, which limits response tokens, has no say here: the file is written whatever number it holds.